A game studio wants to split localization work among several agents: one translates dialogue, another checks text length against the interface, and a lead agent hands out the jobs. The studio runs on AWS, and its engineer needs to know which team arrangements are possible before drawing up the design.

The feature is multiagent orchestration, and Claude Managed Agents on Amazon Bedrock (beta) offers one form of it. Only the `coordinator` multiagent type is available. The `multiagent_20261001` type and advisors are not, so a design that depends on either can't be carried over to Amazon Bedrock as it is.

The studio can make the lead agent a coordinator that lists the translator and the checker. In a coordinator's session, subagents run as the session's IAM role, not their own agent's. Sample requests with the `coordinator` type are on AWS's "Add tools and skills" page.